KPMG's expectation of AI vendors, as KPMG US Vice Chair Todd Lohr stated it in November 2026, is that safety, security, safeguards around the use of AI, and alignment with KPMG's Trusted AI beliefs and programs are central to working together. This applies to all of its vendors. "We're not going to make a trade-off between AI capability and trust. We expect both," Lohr said. He argued that safeguards become more important as models become more capable, and that strong guardrails give organizations the confidence to put powerful AI to work at scale.